Why would a Claude Platform agent hit its limit before the job is done? Either it was given many tools or it has taken many turns. Each tool has to be described to Claude by a definition, and each tool call leaves output behind in a `tool_result` block that accumulates in the history. Both kinds of content count against the same budget, the context window, and a long-running agent can exhaust what is available there before it completes the task.